**Three Claude SDKs that need no helper for a null fallback speed**

Retrying a refused fast mode request through client-side fallback calls for entries whose `speed` is null, so that the retry carries no `speed`. Ruby, TypeScript and Python express this with the language's ordinary empty value:

- Ruby: `{model: model, speed: nil}`
- TypeScript: `{ model, speed: null }`
- Python: `{"model": model, "speed": None}`

The key must be present with that value. An entry that simply lacks it retries at `"fast"`, which returns a 400 error on a model with no fast mode.